**When a skill's output isn't how you like it**

Suppose a drafted invoice reminder or a one-page summary comes out in a form the owner would change. The instructions behind it can be revised: the owner describes the desired difference to Claude, waits for the revised version to appear, and saves the plugin once more, a step that each update needs. This can be done at any time for every skill in the Claude Small Business plugin, which requires a Pro, Max, Ultra, Team or Enterprise plan.